**Q: When I block a connector tool for a Claude Enterprise custom role, I assume users get a permission error if they ask for it. What does the error look like?**

They don't get an error at all. With per-tool permissions, which you set by switching a connector to "Custom" on the role's Connectors tab, Claude sees only the tools you have granted. A tool marked "Blocked" simply isn't visible to it. Suppose a role can use Jira's `search_issues` tool while all the other Jira tools are blocked. A member with that role who asks Claude to create a ticket gets the reply "I don't have a tool for that."